**Two stream variants that close a turn (Claude Managed Agents, Rust SDK)**

`SessionStatusTerminated(_)` and `SessionStatusIdle(idle)` are the variants of `BetaManagedAgentsStreamSessionEvents` that tell a Rust client of Claude Managed Agents (beta) that a turn has ended. Termination always ends the loop. Idle ends it only when `idle.stop_reason.kind()` differs from `"requires_action"`; with that stop reason the loop has to go on reading.

```rust
use anthropic::types::beta::sessions::events::BetaManagedAgentsStreamSessionEvents as Event;

match event {
    Event::SessionStatusIdle(idle) => {
        if idle.stop_reason.kind() != "requires_action" {
            break;
        }
    }
    Event::SessionStatusTerminated(_) => break,
    _ => {}
}
```